# Office Management Questions for Solo Litigators in the litigation-legal Plugin

Anthropic's claude-for-legal repository includes the litigation-legal plugin, whose `/cold-start-interview` skill questions a lawyer about their practice and records the answers in a practice profile. The interview branches by role. On the solo path, Section S3, titled "Office management and landscape," covers seven topics: statute of limitations tracking, case management software, document storage, frequent fora (the courts the lawyer actually appears in), frequent adverse parties or counsel, the bench of co-counsel and referral attorneys, and conflicts clearance. Claude is instructed to skip any question whose answer is obvious from earlier context.

The statute of limitations (SOL) question comes first. The lawyer is asked how SOL cutoffs are tracked across the whole caseload, and the skill wants the real method, whether that is a calendar, case-management software, a paper docket or memory. The skill regards this as the solo counterpart of the in-house "materiality / reserve trigger," reasoning that "missing a SOL is the failure mode that ends a solo career."

Two questions concern tools. For case management, the listed options are Clio, MyCase, PracticePanther, Smokeball, Rocket Matter, paper files, spreadsheets or something else. For storage, the skill asks where matter documents actually live, naming Google Drive, Dropbox, OneDrive, the local filesystem and the case-management tool's own storage.

Conflicts clearance closes the list. The skill observes that a solo practitioner's process is usually informal, consisting of memory plus a check of the client list. It says this is fine and directs Claude to capture the process as it exists.